**A new file that never reached the cloud**

Hannah builds data pipelines in a git repository with no remote. She edited two existing scripts, created a new helper file, and ran `claude --cloud`. The Claude Code cloud session had her edits but couldn't find the helper.

The cause is what goes into the bundle, the package of the local repository that Claude Code uploads when it doesn't clone from GitHub. For a full clone, the bundle includes the repository history across all branches, plus uncommitted changes to tracked files. That is why her edited scripts arrived. Untracked files are not included, so the new helper stayed behind.

To fix it, Hannah runs `git add` on each file she wants the cloud session to see, then starts the session again with `claude --cloud`.